**Running calls from different session threads at the same time**

By default, the session tool runner and the environment worker in the Anthropic Python SDK execute calls one after another. Concurrency across different session threads is opt-in: a number greater than 1 turns it on, and `None` turns it on with no limit. The setting that takes these values is `max_concurrent_calls`, introduced on 2026-12-01 in version 2.16.0.